`/corporate-legal:entity-compliance` is the entity compliance tracker in Anthropic's corporate-legal plugin. It initializes a compliance calendar from the entity list that the plugin's cold-start interview collects during setup. From that calendar it surfaces annual-report and registered-agent deadlines, and it lets the user see which filings fall due across subsidiaries in the next 30, 60 or 90 days.